**The removed double-press `/clear` shortcut in Claude Code**

A double key press could once run `/clear` in Claude Code's fullscreen mode. That shortcut went away on August 20, 2026, with version 2.1.238, which also ended the automatic `/clear` loops that nvim terminals only one row tall had been setting off. After the change, a repaint was the only effect of the keys involved in fullscreen, which are Cmd+K and Ctrl+L.